The tres-invoice-bill-matching skill in the TRES Finance plugin for Claude Code matches ledger transactions to ERP invoices and bills, and its description hands three neighbouring tasks to other TRES skills. General transaction explanations go to tres-tx-story. Ingesting an explorer link into the ledger goes to tres-explorer-tx-to-ledger. Setting up the ERP connection itself goes to tres-settings-management. The matching skill is not supposed to trigger for any of these three requests.